**A member's publish can change how a plugin releases**

When a member or an administrator publishes a version into an organization-owned Claude Enterprise plugin and the publish goes through, the plugin becomes fixed to that version. An administrator picking a version in claude.ai has the same effect. Neither action involves the Plugins API, and the resulting state cannot be switched off, only redirected to the same or another version. This state is called a pin, and your integration sees it as `served_version_pinned: true`.